**Replacing `ask-session` in Claude Desktop tool policies**

A game studio's IT lead applied one per-session approval setting to all kinds of tools in Claude Desktop. After October 2026 the results diverged: built-in tools still asked, a plugin's tools were blocked, and a managed server's entry was invalid.

The shared value was `ask-session`. Claude Desktop v1.40609.0 (2026-08-27) deprecated it in favor of `ask` and accepted it until October 7, 2026, 12:00 PM Pacific Time. After the cut-off it is treated as an unrecognized value, with a different outcome in each place:

| Location | Result |
| - | - |
| `builtinToolPolicy` | `ask` |
| `orgPluginSettings[].tools[].permission` | `blocked` |
| `managedMcpServers[].toolPolicy` | invalid entry |

The IT lead searches all three managed configuration keys and changes every `ask-session` to `ask`.